A cost accountant compares planned operation times with the times recorded on finished jobs, and the two are far apart. It turns out that one system records minutes and the other records hours. He would like to know what a combined dataset does with such rows.

The data-consolidate skill in the Claude for Manufacturing plugin builds that combined dataset from the plant's exports and connectors. When units differ between sources, it tells Claude to flag the values and not to sum them. One case is spelled out: a routing (the list of a part's operations) in minutes and operation actuals from closed jobs in hours. Both rows are flagged, and nothing is converted in the dataset.

The accountant finds these cases in the skill's data quality report, which lists each time-unit flag with both units named wherever routings or actuals were read.